Devon wants a single plugin file that takes a filename typed by a teammate, reads that file, and also knows which files changed in Git. That need fits the legacy command format in `commands/`, which the create-cowork-plugin skill in Anthropic's knowledge-work-plugins repository still allows for argument substitution and inline bash execution.

The skill lists the syntax. `$ARGUMENTS` captures all arguments as a single string, while `$1`, `$2` and `$3` capture positional arguments. `@path` includes file contents in the command context, so `@$1` pulls in the file named by the first argument. The `!` backtick syntax executes bash inline for dynamic context. Devon combines two of these:

```markdown
Review @$1 for security vulnerabilities.
Changed files: !`git diff --name-only`
```

The first line brings in his teammate's file, and the second runs the Git command to supply the list of changed files.